`stream`, `speed` and `fallbacks` are Messages API parameters that a request inside a Claude Message Batch can't set. The value `max_tokens: 0` is excluded as well, although `max_tokens` itself is a normal part of a batch request, for example `max_tokens: 16000`. A Message Batch is a group of requests submitted to the Message Batches API (`POST /v1/messages/batches`) for asynchronous processing. Async tools (the wait tool, or `status` on a `tool_result`) are also unavailable there.